**Pointing Claude at a live feed instead of a picture**

Kwame builds a hobby robot and wants Claude Code to look at what its camera sees. To skip saving snapshots, he gives Claude a path that streams data continuously. The read ends in an error:

```text
Cannot read this as an image: <path> is a pipe or a device, not a regular file, and it sent more than 128MB without ending.
```

Claude Code's Read tool loads no more than 128 MB for an image. When the path is a pipe or a device rather than a regular file, Read stops once more than 128 MB has arrived and returns this message. It is the counterpart of the `File is too large to read as an image` error that oversized regular files produce.

The fix is to point Claude at a regular image file instead. Kwame saves one frame to disk and gives Claude that path.